# Troubleshooting: a Claude Tag channel manager shows "Not in effect"

**Applies to:** Claude Tag (Claude in Slack) on the Enterprise plan.

**Symptom:** Someone was added as a channel manager, a member who sets up Claude in one channel without the Owner role, but the **Add managers** list marks them **Not in effect**. The manager role is a custom role, and it works only on the **Custom roles** access level.

**Cause 1: the member started on another level.** Only members on the User or Claude Code user level are moved to **Custom roles** when added, with a confirmation if they already hold other custom roles. For anyone else, change the level on the Members page.

**Cause 2: a Claude Tag admin added them without enough permission.** The move requires **User Management** set to **Can manage** on that admin's role. Lacking it, the addition still succeeds, but the level stays unchanged. Have the level updated on the Members page.

**Cause 3: an identity provider controls access levels.** In this setup the Members page can't change a level, and adding a manager moves nobody. Place the managers in an identity provider group, then map that group to **Custom roles**.

**Cause 4: identity provider management was turned on later.** The next sync resets every member's level according to the group mappings, so managers who had been moved by hand lose effect until a mapped group includes them. The role and its group survive the sync. Fix the mapping, and skip re-adding anyone.